**I just inherited admin duties for our Claude Console organization and it's a bit of a mess. What routine upkeep should I do with the Admin API?**

Work through it resource by resource:

- **Naming:** give workspaces and API keys meaningful names and descriptions.
- **Members:** audit their roles and permissions regularly.
- **Workspaces:** archive the ones that are unused.
- **Invites:** delete pending invites you no longer need.
- **API keys:** monitor their usage, audit each key's `expires_at`, and rotate keys periodically.

The `expires_at` field says when a key expires and is `null` for a key with no expiration. For rotation, you create the replacement key in the Claude Console, since the Admin API can only read, rename, and change the status of existing keys. Also verify that every request removing access succeeds, as a failed one leaves the access in place.